**Stopping the model catalog request**

By default, Claude Desktop on 3P (third-party) downloads Anthropic's signed model catalog to fill in the picker's model names, descriptions and effort options. The download comes from `downloads.claude.ai`, or from the mirror given in `modelCatalogUrl`. An administrator can stop the request altogether, leaving the app with just the copy bundled inside it. The cost is that effort options for a newer model may be missing until an app update. The control is `modelCatalogEnabled`, a boolean supported since version 2.110.0. Only `false` turns it off, and the Admin Console does not offer it.